Clearing errors quickly is a habit for the on-call engineer at an event-ticketing platform. During a return to an older server version, a message tells him to delete the stored entry that the seating agents use for the venue-map tool, and he is about to comply.

He should leave it alone. The entry is a `wag` credential, which belongs to workload authorization grants (WAG), the beta feature of self-hosted Claude Managed Agents that gets each agent its own OAuth access token for an MCP server. During a rollback, each `wag` credential whose API record was saved beforehand stays in place, and so does its vault, even if an error says to delete the credential.

Deletion has a real effect on traffic. If a `wag` credential or its vault is deleted or archived, running sessions call the MCP server with another credential or with none.